**Q: My understanding is that Anthropic's Zero Trust tiers for agents are something you climb over time, and you're never really finished. Have I got that right?**

Yes. Anthropic's guide "Zero Trust for AI Agents" sets out a three-tier framework meant to accommodate different organizational needs. Organizations begin at the Foundation tier and progress systematically as their deployments scale and their risk increases. The guide states that "The tiers provide a roadmap, not a finish line." Its reason is that threats evolve and controls must advance with them, so by the guide's account the work on controls continues at whichever tier an organization has reached.